**Fix it yourself or ask Anthropic? An escalation reference for Enterprise Frontier Safeguards**

Some situations with Enterprise Frontier Safeguards (EFS, in beta) on Claude Platform on AWS can be resolved in the Claude Console. Others need your Anthropic account team, often before you take the next action.

| Situation | Who acts | What to do |
| --- | --- | --- |
| The EFS card shows **Ineligible** | You | Read the badge's tooltip for the cause and remedy. |
| The card is **Ineligible** on an existing **Legacy ZDR** (Zero Data Retention) workspace | You | Create a new workspace and select the card as you create it. Keep traffic on existing workspaces until the setup check is done. |
| The card is hidden | Account team | Contact them. |
| **Safety Case and Transcript storage** is marked optional | You | Select your bucket anyway, because EFS requires it. |
| That setting isn't shown | Account team | Contact them before saving. |
| The Claude Console refuses your bucket | Account team | Contact them before connecting another bucket. |
| You want a different bucket | Account team | Ask them first. |
| Your bucket stops working | Account team | Tell them as soon as you notice. |

**Safety Case and Transcript storage** sets where Anthropic sends the Transcripts and Safety Cases that your team reads. Left empty, it might cause the save to fail or leave Anthropic Human Review on. Once saved, it can't be cleared while the workspace is on EFS. A bucket that a workspace uses is tied to the organization and its storage destination can't be deleted, so regard that tie as permanent.

The last row is urgent. Anthropic can't write data to the bucket during a failure, and it deletes anything unrecovered about 1 day after the data was sent.